APIs, webhooks and SDKs let customers go beyond using a product and build on top of it. Among the ways a startup can make its product harder to leave, this one ranks as the deepest form of lock-in in Anthropic's Founder's Playbook, a guide to building an AI-native startup. According to the guide, all three of those pieces can be built by Claude Code.